Whose permissions apply when Claude pulls HR records or submits a time off request? They are the permissions of the BambooHR user who made the connection. According to the BambooHR listing in the Claude marketplace, each request is carried out as that connected user and works within the access that user's account has.